**Require approval for each command** is a sub-setting on the **Shell commands** card in Claude for Government. It applies to commands Claude types into the Code tab's terminal in Claude Desktop in every permission mode, and administrators can also use it to force a prompt before Claude uses its shell tool. The separate **Blocked shell commands** list has no effect on those terminal commands.